Claude Code was used by Shopify employees to build and deploy internal tools, according to Anthropic's Shopify case study. Engineers and non-engineers alike created applications in minutes rather than days. The case study also reported that employees who weren't front-end developers could build professional interfaces and workflows that previously required specialized expertise.